Which headers does a hand-written request need? A developer porting a karaoke-night playlist helper to a minimal HTTP client wants a model to copy. She signs in with `ant auth login`, using `ant`, the Claude Platform command-line tool.

Anthropic's example `curl` call to the Messages API sets three headers:

```bash
curl https://api.anthropic.com/v1/messages \
  -H "Authorization: Bearer $(ant auth print-credentials --access-token)" \
  -H "anthropic-version: 2026-10-21" \
  -H "content-type: application/json" \
  -d '{
    "model": "claude-opus-5-6",
    "max_tokens": 256,
    "messages": [{"role": "user", "content": "hi"}]
  }'
```

`Authorization` carries the `ant` access token as a bearer token. The other two are `anthropic-version: 2026-10-21` and `content-type: application/json`, the latter matching the JSON body. The example sends no `x-api-key` header, since that header is only for API keys. If she later runs the request in CI, Workload Identity Federation is the method to use there.